**Moving from page to page within one site**

After reading a page, Claude can go on to linked pages with no prompt, provided they are on the same site as the address it fetched. A redirect cancels this: once the address has sent Claude to a different site, no link on the resulting page is fetched unprompted. This is the Manual mode rule for links on fetched pages in Cowork tasks on your computer, in the latest Claude Desktop. Older versions and cloud tasks may differ, and own-model-provider deployments are excluded.